Hugo, a freelance web developer, kept a list of three annoyances with his coding assistant. His extra standing instructions worked only in one-shot runs, a broken settings file was hard to track down, and a warning about the conversation being compacted showed up earlier than he liked.

Claude Code 1.0.51 changed all three. The `--append-system-prompt` flag, which adds text to the system prompt, became usable in interactive mode, where previously it worked just with `--print`/`-p`. The `/doctor` command gained the ability to help identify and fix invalid setting files. And the auto-compact warning threshold rose from 60% to 80%, so the warning appears later than before.

After updating to 1.0.51, Hugo could pass `--append-system-prompt` when starting an ordinary interactive session and run `/doctor` whenever a settings file looked wrong.